**Q: `/claude-api build-eval` proposed test inputs and then just stopped. I didn't object, so why isn't it moving on?**

It is waiting for your approval. The `/claude-api build-eval` workflow in the `claude-api` skill always needs two sign-offs from you: one on the eval's inputs and one on the grading method. Each is a literal pause in which Claude states its proposal, asks for approval, and waits for a clear yes. Silence doesn't count, and neither does Claude's own judgment that the proposal is fine.

These are the only points where the workflow waits for a written reply instead of a click. If agreement took several rounds of changes, expect Claude to restate the final version in one message and confirm it once more before building on it.